Players of a board game argue about rules, so its publisher is building a referee chatbot in Go. The bot looks up rulebook paragraphs and sends them to the Claude API as `search_result` blocks, which carry the developer's own retrieved text. Players want to see the rule behind every ruling, and the developer is looking for the switch that makes Claude's answers point back to the paragraphs.

That switch sits on the block itself. In the Anthropic Go SDK, citations are enabled by setting `Citations` on the `anthropic.SearchResultBlockParam` to an `anthropic.CitationsConfigParam`, whose `Enabled` field is written with the `anthropic.Bool(true)` helper:

```go
anthropic.ContentBlockParamUnion{OfSearchResult: &anthropic.SearchResultBlockParam{
    Source:    "https://rules.example.com/trading",
    Title:     "Trading",
    Content:   []anthropic.TextBlockParam{{Text: "Players may trade only on their own turn."}},
    Citations: anthropic.CitationsConfigParam{Enabled: anthropic.Bool(true)},
}}
```

On the response side, the bot reads the cited text from the `Citations` field of each `TextBlock` and shows it under the ruling.